Before dawn, a ski resort's agent compiles the snow report. The developer's watchdog treats any unfamiliar status as a crash and launches a duplicate job, so some mornings guests get two reports.

The unfamiliar value is `rescheduling`. In Claude Managed Agents (beta) it means that a transient error occurred and the platform is retrying automatically, so the watchdog should keep waiting. `running` means that the agent is actively executing. `terminated` means that the session has ended, either through an unrecoverable error or because it was archived. A session that completes its work goes `idle` instead.

The Python SDK reads the current value like this:

```python
retrieved = client.beta.sessions.retrieve(session.id)
print(f"Status: {retrieved.status}")
```

A replacement job is worth considering only on `terminated`, and only after ruling out that someone archived the session on purpose.